**Q: A colleague told me there's a way to mark up a PDF together with Claude instead of getting back a finished file. What is it, and what do I pass to it?**

That is the `/pdf-viewer:annotate` command, which belongs to the PDF Viewer plugin in Anthropic's GitHub repository anthropics/knowledge-work-plugins. It annotates a PDF collaboratively. Claude walks through the document with you, proposing and applying annotations section by section, and you review each batch in the plugin's live viewer before Claude continues. The command takes a path or a URL to the PDF as its argument, and its argument hint is `[path-or-url]`:

```
/pdf-viewer:annotate [path-or-url]
```

Replace the bracketed hint with the location of your document.